Someone who wants a structured course on what AI can and cannot do, with a quiz to finish on, can find one at academy.claude.com. That site, Claude Academy, lists a 13-lesson course whose final items are a Course Quiz and a completion badge. Its title is "AI Capabilities and Limitations".